`manifest_version` on a plugin version in the Claude Plugins API, available to Claude Enterprise organizations only, normally reflects the `version` in the Plugin's manifest. For a synchronized plugin, one whose versions come from a repository, the `version` of its `marketplace.json` entry can take the manifest's place. The field is also `null` for any version stored before claude.ai began recording it in August 2026.